**Q: Which tools in the Clio plugin for Claude cover legal research and citations? I want the exact names.**

The Clio plugin's research and citation tools include these seven:

- `start_research`
- `search_legal_documents`
- `get_legal_document`
- `search_courts`
- `match_authority`
- `get_authority_match`
- `show_cited_authorities`

They belong to a plugin that lets users search case law, legislation and commentary in Clio Library, read the full text of any decision or statute, hand harder questions to Vincent (Clio's legal AI agent), and verify the authorities cited in a document they supply. The plugin requires Clio Work, and available features and jurisdictions depend on the user's plan.